**Questions and answers: the DocSend connector for sales and financial services teams**

*What is the DocSend connector?*
It is a Claude marketplace listing that links Dropbox DocSend with Claude. Once connected, a user can use natural language to manage data rooms and document workflows, to analyze engagement, and to take action.

*What can a sales team do with it?*
The listing names four sales tasks. A seller can create links for proposals and presentations, manage the access that prospects have, understand how buyers are engaging, and prioritize next steps.

*What can a financial services team do with it?*
Here too the listing names four tasks: managing sensitive client and stakeholder workflows, controlling access to shared materials, monitoring engagement, and getting quick answers to questions about the team's DocSend data.

*Where do the two workflows differ?*
Both involve access and engagement. The sales description is written around prospects and buyers, and it ends with deciding what to do next. The financial services description is written around clients and stakeholders, and it ends with answering questions about DocSend data.

*What data can Claude reach through the connector?*
Claude can work with five kinds of DocSend material that the user has authorized: Spaces, content, links, permissions and engagement data. The listing states that the connector does this "while respecting your existing access controls."